Adaptive thinking includes interleaved thinking, the reasoning Claude can do after a tool returns and before its next call or answer. How it is turned on depends on the product. The Messages API has it on by default. Managed Agents has it always on, since Managed Agents sets adaptive thinking itself. Claude Opus 4.5 and Claude Haiku 4.5 are exceptions: they interleave only on the Messages API, with the deprecated extended thinking and a beta.